# Worked Example: A First CDK Deploy of a Fork

Suppose a developer forks anthropics/riv2025-long-horizon-coding-agent-demo, the Long-Horizon Coding Agent built for the AWS re:Invent 2025 demo, and wants it in `us-east-1` on a fresh AWS account. The repository is archived and unmaintained. Its LEARNINGS.md, however, was written as a checklist for new deployments: it logs the issues from a from-scratch deployment to a new account and GitHub repository, with placeholders in place of account numbers, resource IDs and repo names.

The developer begins with the shell. In the recorded deployment, an `AWS_REGION` exported to a non-target region was picked up by CDK, which tried to deploy there and hit VPC-not-found errors. Clearing the variable avoids this:

```bash
unset AWS_REGION
```

Passing the region explicitly, as in `make deploy-infra AWS_REGION=us-east-1`, is the other option.

Bootstrapping follows. The recorded first deploy stopped with "SSM parameter /cdk-bootstrap/hnb659fds/version not found", so CDK must be bootstrapped for the account and region pair beforehand:

```bash
cdk bootstrap aws://<ACCOUNT_ID>/us-east-1
```

The stack attaches policies to the AgentCore execution IAM role, which a new account lacks, so deployment takes two passes. If a failed attempt has already left an orphaned ECR repository, the developer deletes it manually in the AWS console. The first pass omits the role name:

```bash
make deploy-infra AGENTCORE_ROLE_NAME=""
```

An empty name causes no harm here, since `infrastructure/lib/claude-code-stack.ts` places the whole policy attachment block behind `if (agentCoreRoleName)`. The developer then creates the execution role manually and runs `make deploy-infra` a second time, with the role name, to attach the generated policies.